**Our deploy pipeline marks credentials "verified" once the create call succeeds. Is that a fair signal?**

It's a misleading one. Claude Managed Agents (beta) stores vault credentials exactly as provided and doesn't validate them until session runtime. This holds for every credential type, MCP and environment-variable alike. A successful create tells you the credential was saved, not that the third-party service will accept it, so a mistyped secret gets saved just like a correct one.

A bad value shows up later, as an authentication or downstream error emitted during a session. To verify a credential, have the pipeline run a session with the vault attached that actually calls the service, and check for such errors. The session continues despite them, so look for the error itself.